A team behind a travel booking assistant buys its Claude access through a cloud vendor. Its engineers want to keep that setup in Terraform, next to the rest of their infrastructure, and wonder whether each cloud needs a separate tool.

The Anthropic Terraform provider covers cloud platforms through one argument, `platform`, in the `provider "anthropic"` block. The value tells the provider where the resources are managed:

* `"aws"` selects Claude Platform on AWS.
* `"google_cloud"` selects Claude Models on Google Cloud (Anthropic managed).
* `"bedrock"` selects Claude Managed Agents on Amazon Bedrock.

Each value comes with its own required arguments. If the travel team runs on Google Cloud, its block reads:

```hcl
provider "anthropic" {
  platform             = "google_cloud"
  google_cloud_project = "my-project-id"
  workspace_id         = "wrkspc_01AbCdEf23GhIj"
}
```

The Terraform Registry entry for `anthropics/anthropic` lists every argument the provider accepts.